**Q: Before I try the tres-report-create skill: it only reads and exports, and isn't meant to change anything in my TRES Finance data, correct? And what does it assume if I leave details out?**

Correct. The tres-report-create skill in the TRES Finance plugin for Claude Code calls itself a read/export skill and tells Claude never to run mutations that modify platform data. Before triggering an export, Claude must confirm the report type, plus the date range if the report requires one. Unless you specify otherwise, `currency` defaults to `"usd"` and `outputFormat` defaults to `"CSV"`. The skill also forbids truncating or shortening transaction hashes, addresses, report IDs or `identifier_In` values, which must always be shown and passed in full.